**Q: How can I tell whether a Claude API tool call came straight from the model or from sandbox code? My check for `code_execution_20260521` never matches, even though that's the version I declared.**

Read the `caller` field on the response's `tool_use` block, which identifies which caller called the tool.

Your check fails because the tag doesn't track the declared version. With programmatic tool calling, where code in the code execution sandbox calls your tools, response blocks always tag the caller as `code_execution_20260120`. That holds when the request declared `code_execution_20260521` too. Match on `code_execution_20260120` and the check works under both versions.

On the request side, the two values are interchangeable in a tool's `allowed_callers` array, so you don't need to change your tool definitions.